**Questions and answers: researching a relative's Nazi Party membership with Claude**

*Is there a Claude plugin for looking up members of the Nazi Party?*

Yes. The Claude marketplace on claude.com lists a plugin called "NSDAP Archiv - DER SPIEGEL". It can be added to Claude to search for members of the NSDAP, the Nazi Party.

*Who made the records searchable?*

The plugin's listing credits DER SPIEGEL, stating that "DER SPIEGEL has made the Nazi Party membership records searchable".

*Whom does the listing address?*

It is written for people looking into their family's past. The example relative is a grandfather, and the listing asks whether he belonged to any of three organizations: the Nazi Party, the SS or the Waffen-SS. It then asks, "What does that tell you — and how can you dig deeper into your family’s history?"

*Which tools come with the plugin?*

There are four. The names of `search_membership_records` and `get_membership_record` both mention membership records, the first with the verb "search" and the second with the verb "get". The remaining tools are `answer_background_question` and `get_feedback_contact`.

*How is "NSDAP Archiv - DER SPIEGEL" added to Claude?*

Its marketplace page carries an "Add to Claude" link, which opens in a new tab.